`ssh.log`, in the device's Claude Desktop logs directory, names the hosts that Claude Desktop connects to. When `remoteFileDownloads`, the key that controls downloads from remote sessions, is set to `all`, the file also records the size and duration of each copy. It doesn't identify the files: Claude Desktop's logs and telemetry keep no list of what users downloaded from a remote host.